**Briefing: what support practitioners say about Claude's accuracy, reasoning and vendor help**

This briefing covers five testimonials from Anthropic's customer support solutions page. Each statement is the speaker's own assessment, and none cites a numbered model version.

**Accuracy in sensitive cases.** Chyngyz Dzhumanazarov, a co-founder and CEO, said: "Claude Sonnet delivers the best accuracy, which is crucial for our highly sensitive use cases like refunds and cancellations."

**Multi-step processes.** Ashwin Sreenivas, a CTO and co-founder, described Claude as "uniquely skilled at understanding and following intricate, multi-step processes with high accuracy." Sreenivas also said it can navigate the nuanced business logic of each company's support processes and catch potential errors before they happen.

**Infrastructure decisions.** For co-founder John Wang, Claude's performance was strong enough to prompt a reevaluation of the company's entire model infrastructure. Wang gave two reasons: reasoning capabilities that are significantly better, and a conversational tone that feels much more natural even out of the box.

**Help from Anthropic.** Nhung Ho, a Vice President of AI, spoke about the working relationship. Ho said Anthropic provides exceptional support, including direct access to expert researchers who help the team get the most out of Claude, and called the close partnership "instrumental in pushing output quality for our customers."

**Division of labor.** Jack Hutton, Principal Product Manager for Amazon Q in Connect, offered a forecast about generative AI broadly, Q included. Hutton predicted that businesses will use it for ambiguous and highly fluid self-service use cases, which lets human agents focus on complex issues requiring expertise and enhances customer satisfaction and employee development.